One hour is the typical lifetime of a Microsoft Entra ID access token. A developer who fetched a token in the morning with the Azure CLI command `az account get-access-token` and reuses it in the afternoon against Claude in Microsoft Foundry is likely sending an expired credential. Token validity and expiry are the things to check whenever an Entra-authenticated Foundry request comes back as `401 Unauthorized`.